Best-effort retries in fallback credit deserve monitoring. Fallback credit is the Claude Platform beta (header `fallback-credit-2026-07-01`) that discounts cached tokens when a refused request is retried on another model with a credit token. If the token fails on a best-effort retry, the request succeeds anyway and is billed at the normal price. To find out why the token failed, log `usage.fallback_credit.status.reason` from the retry response.